**When the retry belongs on the client**

Two engineers at a real estate listings company both need refused requests tried again. One works on a platform where the API's built-in retry isn't offered. The other wants the backup model chosen by the customer's subscription tier.

Neither should use server-side fallback, the Messages API beta (`server-side-fallback-2026-07-01`) that retries within one call on the Claude API and Claude Models on Google Cloud (Anthropic managed). The first engineer needs client-side fallback, in which the SDK does the retry. It is the choice whenever server-side fallback doesn't cover the model or platform, or when a developer simply wants the SDK to retry. The second engineer's choice of model depends on app logic, so the approach is retrying the refused request on another model that the app picks.

A request can't combine `fallbacks` with the client-side fallback middleware.